**Asking for the current interval before recommending a new one**

Without a live link to the plant's CMMS, its computerized maintenance management system, the current preventive maintenance (PM) plan is among the inputs that are lost. A proposal to change a PM interval then begins with a question about what the interval is today, and becomes a recommendation. That is how the PM adjustment step of `breakdown-diagnosis`, a skill in Anthropic's Claude for Manufacturing plugin, works in its degraded form. Connected or unconnected, the skill retains the step.